Aggregate questions over a table placed directly in context went poorly for Claude Sonnet 5: three runs scored 6, 7, and 7 correct out of 25, averaging 26.7%. The table was a CSV of 1,862 rows. Those runs used a 4,000-token output cap and no prompt caching, and thinking was turned off since the in-context method could not finish at the default. The alternative Anthropic compared it with uploads the CSV via the Files API and uses the `code_execution_20260120` tool. The comparison is the data-file question set.